A standard authorization request for signing in with Claude (beta) can stop at an error page and never redirect back to the app. Two problems cause this. In the first, a parameter is missing or invalid, and the request has to be corrected in your code. In the second, the request names a scope that your app isn't allowed to use. Resolve that by enabling the scope on the app's **Permissions** tab, or by dropping it from the request.